There are two ways to pull Claude support for Apple's Foundation Models framework into a Swift project. Inside Xcode, the **File** menu has **Add Package Dependencies…**, where you type in the repository URL. In a manifest, you list the repository yourself:

```swift
dependencies: [
  .package(url: "https://github.com/anthropics/ClaudeForFoundationModels.git", from: "0.1.0")
]
```

That snippet belongs in `Package.swift`, and either route installs the beta package Claude for Foundation Models.